Model and effort comparisons published in "Optimizing for cost and intelligence," Anthropic's Claude Platform guide, serve as a starting point for a decision and do not guarantee a result. Many of the benchmarks behind them are public, so the models under test might have seen those tasks during training. A developer picking a Claude model or an effort level (a per-request setting that trades cost for intelligence) should treat the figures as guidance and confirm the outcome on their own tasks.